"Quick Start - Hello World Zoom App" is an example in the `zoom-apps-sdk` skill of the Zoom plugin, a partner-built Claude plugin kept in the anthropics/knowledge-work-plugins repository on GitHub. The example describes itself as a complete working Zoom App. It has two halves: an Express backend written in `server.js`, and a frontend page, `public/index.html`, that uses the Zoom Apps SDK. The file lives at `partner-built/zoom-plugin/skills/zoom-apps-sdk/examples/quick-start.md`.